Omni Analytics, the Claude marketplace plugin for asking business questions through Omni's semantic model, includes three dashboard download tools. In the order its listing gives them, they are `startDashboardDownload`, `checkDashboardDownload` and `fetchDashboardDownload`. The names share the ending "DashboardDownload" and differ in their opening verbs. They count among the plugin's 24 listed tools.